**Tool use and Claude 3.5 Sonnet: availability dates**

Tool use became available on May 30, 2024, and Claude 3.5 Sonnet became generally available on June 20, 2024. The evaluation data in the Claude Cookbook guide "Retrieval augmented generation" (published July 2, 2024) treated these as two separate events, each with its own date. A generated answer in the guide's recorded run that gave only the June date was marked incorrect for missing the tool use date.